**Which kinds of Bedrock calls to Claude can carry a user profile ID? We run a mix: live Messages API traffic plus nightly batch jobs.**

Your live traffic can carry it, and your batch jobs can't. User profiles work on Claude in Amazon Bedrock (`bedrock-mantle`). On Claude on Amazon Bedrock (`bedrock-runtime`), they work with the Messages API, `InvokeModel`, and `Converse`, and streaming is included.

Leave the ID out of batch inference jobs. Any request without the ID isn't attributed to an end customer, so the nightly work goes unattributed. Omit the ID from Claude Opus 4.1 requests too, since a request to that model with the ID can fail with a `400`.